**`src/helpers/beta/` in the Anthropic TypeScript SDK**

`src/helpers/beta/` holds the beta helpers of the Anthropic TypeScript SDK (`@anthropic-ai/sdk`). Their names are prefixed `beta`, as in `betaZodTool` and `betaTool`. GA helpers stay in `src/helpers/`. A `helpers/beta/<name>` subpath is a flat file, because the wildcard export doesn't resolve a directory:

```
subpath: helpers/beta/<name>
file:    src/helpers/beta/<name>.ts
```